"I know the chat contains a report that Claude made, but what do I put in the URL to look it up?" asks an IT administrator who has only the chat's id and the file's display name.

In the Claude Compliance API, the lookup `GET /v1/compliance/apps/chats/generated-files/{claude_gen_file_id}` needs the path parameter `claude_gen_file_id`, a string such as `claude_gen_file_abc123`. That value comes from the chat's messages, so the work takes two requests:

```
GET /v1/compliance/apps/chats/{claude_chat_id}/messages
GET /v1/compliance/apps/chats/generated-files/{claude_gen_file_id}
```

The administrator reads `chat_messages[].generated_files[].id` from the first response and places that id in the path of the second. The second response holds the metadata of the file, which the assistant created via tool use.